# Claude Code before and after: behavior that changed from 2.0.64 to 2.1.0

Several releases of Claude Code, Anthropic's terminal coding tool, moved or removed something that users already relied on. The table compares the earlier behavior with its replacement.

| Area | Before | After | Version |
|---|---|---|---|
| Tools for agent and bash output | AgentOutputTool and BashOutputTool | One unified TaskOutputTool | 2.0.64 |
| Quick memory entry | The # shortcut | Tell Claude to edit CLAUDE.md | 2.0.70 |
| Thinking toggle | Tab | Alt+T | 2.0.72 |
| Entering plan mode | Permission prompt | No approval needed | 2.1.0 |
| "Interrupted" message | Red | Grey | 2.1.0 |

The changelog explains two of these changes. The thinking toggle left the Tab key to avoid accidental triggers, and grey was chosen for "Interrupted" so that the message would look less alarming.

Thinking mode had already changed once before its shortcut moved. Version 2.0.67 turned it on by default for Opus 4.5 and relocated its configuration to `/config`. That version also gave `/permissions` a search, where pressing `/` filters rules by tool name.

Three of these releases carried performance gains as well. Auto-compacting became instant in 2.0.64, the release in which agents and bash commands gained the ability to run asynchronously and wake the main agent with messages. Memory usage for large conversations improved by 3x in 2.0.70. File suggestions for @ mentions became about 3× faster in git repositories in 2.0.72.